Aisha publishes a helper plugin, `secrets-vault`, in her company's Claude Code marketplace and marked it to start switched off. A colleague installs a different plugin, `deploy-tools`, and finds the helper switched on. Aisha assumes her setting was lost.

Claude Code is behaving as designed. Her manifest sets `defaultEnabled`, the `plugin.json` field for whether a plugin starts enabled, to `false`. But `deploy-tools` lists her plugin as one it depends on:

```json
{
  "name": "deploy-tools",
  "defaultEnabled": true,
  "dependencies": ["secrets-vault"]
}
```

When a user installs a marketplace plugin and it starts enabled, the marketplace plugins it depends on also start enabled, even when those plugins set `defaultEnabled` to `false`. A dependency is a plugin that must be enabled for the other one to work, so `secrets-vault` came on together with `deploy-tools`.